**Pull request walkthroughs in Claude Code**

A pull request walkthrough is a way to use Claude Code, Anthropic's AI coding agent, for reviewing code that someone else wrote. Paste the URL of the pull request (PR) into the prompt and ask Claude to walk you through the diff, which is the set of changes the PR proposes. It is the reviewing side of Claude Code's git workflow, which also covers creating commits, branches and pull requests for your own work.